`break` and `runner.append_messages(message, tool_results)` have opposite effects on a tool function in the Python SDK's tool runner (beta) for the Claude API. After `append_messages`, the function runs regardless of the results you supplied. Leaving the loop with `break` stops it, but the call stays pending, so call `runner.close()` first. Here `approved` is your own check:

```python
for message in runner:
    if not approved(message):
        runner.close()
        break
```